**Reference card: how the full eval viewer presents each artifact**

The full viewer is the richer of the two reports in the Claude API eval hill-climbing workflow (`/claude-api hillclimb`), which improves a Claude app round by round against a fixed eval. An attachment is an entry in an `attachments` list, and its `kind` field selects the display. This card applies to the full viewer only, since the lite report renders none of it.

| `kind` | Display | Control |
|---|---|---|
| `image`, `svg` | Drawn inline | Hide/Show toggle |
| `html` | Scrollable iframe, sandboxed | Hide/Show toggle |
| `pdf` | The browser's native viewer | Hide/Show toggle |
| `json`, `text` | Inside a `<pre>` element | Hide/Show toggle |
| `file` (docx, pptx and anything else) | Not rendered | Download chip |

**Size.** A referenced file under about 2 MB is inlined into `report.html`. Anything bigger remains a download link, which stops the report from ballooning. A reviewer therefore meets a download in two situations: the kind is one that the viewer does not render, or the file is over the inlining limit.

**Fenced blocks.** Content can also be rendered without an attachment. When an assistant turn's `content` holds a fenced block tagged `html`, `svg` or `json`, the viewer adds a "> Render" toggle by itself, and the runner writes nothing extra.

**One slot per artifact.** Once a turn carries `attachments`, the viewer withholds the "> Render" toggle from the fenced blocks in that turn's text. An attached output is listed a single time in `attachments`, and the response text stays as plain source.